**My habit in Rust is to return on the first error. Does `SessionError` in a Claude Managed Agents stream mean the run is dead?**

Not by itself. Treat a `SessionError` event in Managed Agents (beta) as something to log, then go back to the stream. If the session gives up, it tells you with a later `SessionStatusIdle` or `SessionStatusTerminated` event, and your exit logic belongs in those arms:

```rust
use anthropic::types::beta::sessions::events::BetaManagedAgentsStreamSessionEvents as Event;

// inside `match event { ... }`
Event::SessionError(event) => eprintln!("Session error: {:?}", event.error),
```

A failure of `stream.try_next()` is a different case. That can happen before the turn is over, and the fix is to reopen the stream, read the history and skip event IDs you've handled.